First drafts from a museum's AI caption writer are close but rarely ready, and the curator wishes something would critique each one and send it back for another try. Anthropic's "Building Effective AI Agents" guide describes that arrangement as an evaluator-optimizer workflow. Two AI systems work in iterative cycles: one generates content, and the other evaluates it and provides feedback. The cycle repeats until quality standards are met. According to the guide, the pattern delivers significant improvements when properly implemented, though it comes with higher token costs. For the curator, one system would write a caption, the second would assess it and respond, and the first would revise until the caption meets her standards. She should budget for more tokens than a single pass would use.